The Wolfram MCP Server handles a query in a sequence that the Wolfram listing in the Claude Marketplace describes. A user first submits the query. The large language model (LLM) then works with Wolfram to convert it into Wolfram Language so that it can be evaluated precisely. Finally, the exact results of that evaluation are incorporated into the response that the LLM provides.